Writing an in-house verifier for the beta Access Transparency transparency log is an option when Anthropic's open-source `axt-verify` does not suit your team. Your code should follow the documented verification checklist in order, from checking key fingerprints and the checkpoint's origin and signatures, through the append-only and inclusion proofs, to saving state for the next run. One capability matters when picking a dependency: it should be a tlog-tiles library with support for ECDSA note keys.